A founder selling accounting software sees two rival companies above her in nearly every search and wants to know exactly where they are ahead.

The competitor comparison step of the `/seo-audit` skill, part of Anthropic's marketing plugin in anthropics/knowledge-work-plugins, has Claude compare each competitor on seven points. Keyword overlap shows terms both sites rank for and who ranks higher. Keyword gaps are terms the competitor ranks for that she does not. Domain authority signals rest on backlink profiles, referring domains and content depth. Content depth covers average length, topic breadth and publishing frequency. The remaining points are backlink profile observations, SERP feature ownership (who appears in special search results features), and technical advantages such as site speed, mobile experience and structured data usage.

She runs `/seo-audit` with her domain, chooses "Competitor SEO comparison", and names the two rivals.